**When a user leaves one of Claude's questions blank**

Sofia built a trip-planning chat where Claude sometimes shows a card of questions. Travelers often pass over one, type a reply in the chat box instead, or close the card. She has been sending the made-up answer "n/a" for all three cases.

The Claude Agent SDK for TypeScript can express the difference. Version 0.3.312 added `unanswered` to the per-question `annotations` of answers to AskUserQuestion, the tool through which Claude asks the user questions. It takes one of three values: `skipped`, `replied_in_chat` or `dismissed`. These match Sofia's three cases in order.

There is one precondition. Her app should send `unanswered` only when the `system/init` message lists the `ask_user_question_unanswered_v1` capability. It should check that list for each session and leave the field out when the capability is absent.